**Code review: saving EFS buckets and keys with the Python SDK**

The script under review configures Enterprise Frontier Safeguards (EFS, beta, called Preview by Google Cloud) for a platform that serves Claude to end customers from Google Cloud. It calls the data controls API, which tells Anthropic which buckets and encryption keys to use. This is the version approved after review:

```python
import anthropic

project_number = "123456789012"
client = anthropic.Anthropic()

external_key = client.organization.external_keys.create(
    display_name="efs-google-cloud-us",
    provider_config={
        "type": "gcp",
        "key_name": "projects/KEY_PROJECT_ID/locations/LOCATION/keyRings/KEY_RING/cryptoKeys/KEY",
    },
)

controls = client.beta.organization.providers.google.projects.data_controls.update(
    project_number,
    cmek={"type": "enabled", "external_key_ids": {"us": external_key.id}},
    storage={
        "type": "enabled",
        "buckets": {
            "us": {
                "project_number": "BUCKET_PROJECT_NUMBER",
                "bucket_name": "YOUR_BUCKET_US",
            },
        },
    },
)
```

**Comment 1: two project numbers.** The first draft passed the bucket's project as the positional argument. That argument must be the number of the project that calls Claude. Buckets may live in a different project, and their project number goes inside each bucket entry, copied with the bucket name from Terraform's output.

**Comment 2: which key identifier.** The draft put the Cloud KMS resource path in `external_key_ids`. The path belongs in `key_name` at registration. The map needs the `ekey_` ID that `external_keys.create` returns, listed by region. Keep a copy of that ID.

**Comment 3: deployments without a key.** `cmek` stands for customer-managed encryption key. A platform that never created a key should drop the argument.

**Comment 4: a return value is not completion.** Anthropic verifies each bucket and key afterward, usually in about half an hour. Follow up with `client.beta.organization.providers.google.projects.data_controls.retrieve(project_number)` until all show `active`. On a failed check, repair whatever the response identifies and resubmit the update.